Deleting a file in Microsoft 365, removing a person's access, or editing a retention or data loss prevention (DLP) policy has no effect on a version of that file that lives outside Microsoft 365. An organization's inference hook, where one is in use, is shown only that version's name and path, though text Claude goes on to read from it is visible to the hook. Such a version is a saved copy made through the Microsoft 365 connector for Claude, a feature in gradual rollout that not every organization has.